**Checklist time. What about the connector itself, its type, auth setting and setup flow, decides whether Claude sign-up is possible?**

Three conditions apply to the connector for sign-up with Claude (currently a Beta Service):

- It must be a remote connector.
- Its listing must have **Authentication requirement** set to **Always required**.
- Claude must show no form before the connector connects. A region picker or a field for a server URL would each break this rule.

If any of the three fails, the connector can't offer **Continue with Claude** sign-up. Other prerequisites apply separately, such as a published Verified listing with one server address and the Admin role in a Claude Console organization.